**How should I parse `plugin_errors` versus `plugin_warnings` in a marketplace validation report, and which one decides pass or fail?**

Errors decide it, together with the manifest. In a report from the Plugins API's `validate_repository` or `validate_archive` (Claude Enterprise), `valid` is `true` when `marketplace.json` is well-formed and `plugin_errors` is empty. Warnings never make it `false`.

The shapes differ. `plugin_errors` has one `{name, error, error_code}` entry for each plugin a synchronization would skip. `plugin_warnings` has one entry for each plugin with warnings, and nests a list of `{message, error_code}` inside it:

```json
{
  "plugin_errors": [
    {
      "name": "deploy-helper",
      "error": "The plugin has a top-level bin/ directory.",
      "error_code": "marketplace_sync_bin_directory_not_allowed"
    }
  ],
  "plugin_warnings": [
    {
      "name": "release-notes",
      "warnings": [
        {
          "message": "plugin.json has unrecognized top-level keys: owners",
          "error_code": "marketplace_sync_plugin_unrecognized_keys"
        }
      ]
    }
  ]
}
```

Here `deploy-helper` alone makes the report invalid.